**`client.beta.messages.create` for summary-only continuation (Python)**

`client.beta.messages.create` runs threshold compaction, the Claude API's beta automatic summarization, when it receives `betas=["compact-2026-01-12"]` and a `compact_20260112` edit. To continue from the summary alone, store the entire `response.content` as the assistant message. Any `compaction` block, which holds the summary, is part of that content and so travels into later requests with no extra handling.

```python
response = client.beta.messages.create(
    betas=["compact-2026-01-12"],
    model="claude-opus-5-6",
    max_tokens=16000,
    messages=messages,
    context_management={
        "edits": [
            {
                "type": "compact_20260112",
                "trigger": {"type": "input_tokens", "value": 100000},
            }
        ]
    },
)
messages.append({"role": "assistant", "content": response.content})
```